**Binding values in the Snowflake SQL API v2**

Anthropic's claude-tag-plugins repository includes a snowflake-api skill whose endpoint reference describes how to pass values into SQL sent to `POST /api/v2/statements`. A binding supplies a value separately from the SQL text. The statement marks each slot with a positional `?`, and the request's `bindings` object fills the slots. That object is 1-indexed and its keys are strings, so `"1"` fills the first `?`, `"2"` fills the second, and so on in order. The SQL API does not support named placeholders or `:1`-style numeric placeholders, and multi-statement requests cannot use bindings at all.

Each entry has the shape `{type, value}`. The value is always a string, and `type` tells Snowflake how to coerce it:

| Type | SQL type | Value format |
|---|---|---|
| `FIXED` | INTEGER/NUMBER | decimal string |
| `REAL` | FLOAT | decimal string |
| `TEXT` | VARCHAR | raw string |
| `BINARY` | BINARY | hex-encoded string |
| `BOOLEAN` | BOOLEAN | `"true"` / `"false"` |

Temporal types count from the epoch, in two different units. `DATE` takes milliseconds since epoch as a string. `TIME`, `TIMESTAMP_LTZ` and `TIMESTAMP_NTZ` take nanoseconds since epoch as a string. `TIMESTAMP_TZ` adds an offset, in the form `"<nanoseconds-since-epoch> <offset-minutes>"`. A caller holding a human-readable date or time literal can bind it as `TEXT` and let Snowflake auto-detect the format.

For a batched `INSERT ... VALUES (?)`, an array binding sets `"value"` to a JSON array of strings:

```json
{
  "statement": "INSERT INTO MY_TABLE VALUES (?)",
  "bindings": { "1": {"type": "TEXT", "value": ["foo", "bar"]} }
}
```